Two products at a home-renovation company run on Claude Fable 5.2 with invalid thinking blocks discarded, using the beta setting `thinking.block_binding.prefix_mismatch_behavior` at `"drop_block"` with the `thinking-binding-controls-2026-08-01` header. The paint estimator rewrites an earlier message on every turn. The flooring planner does so about once per conversation. Finance asks for a single overhead figure covering both.

One figure won't fit both, because the increase in output tokens depends on how often the harness edits earlier turns. Anthropic tested the worst case, in which earlier thinking was dropped on every turn. Claude Fable 5.2 did its thinking again and used more output tokens. The paint estimator matches that case, and the flooring planner does not.

The team should measure output tokens for each product on its own tasks. Keeping the history append-only, apart from compaction and context editing, means no thinking is dropped.